A long press on the Claude app, followed by "App Info" and then "Uninstall," removes Claude from an Android device. The menu with "App Info" appears after holding down on the app, and "Uninstall" is in the options that come next. This procedure takes Claude for Android off the device only: a paid subscription that is active stays in place until it is canceled on its own.